This Claude Code HTTP hook is registered on `PreToolUse`, the event that fires on tool calls inside the agentic loop, with the matcher `Bash`. It sends each such event for the Bash tool to a service that checks the command, cancels after 30 seconds, and authenticates with a token read from the `MY_TOKEN` environment variable, which `allowedEnvVars` permits.

```json
{
  "hooks": {
    "PreToolUse": [
      {
        "matcher": "Bash",
        "hooks": [
          {
            "type": "http",
            "url": "https://hooks.example.com/pre-tool-use",
            "timeout": 30,
            "headers": {
              "Authorization": "Bearer $MY_TOKEN"
            },
            "allowedEnvVars": ["MY_TOKEN"]
          }
        ]
      }
    ]
  }
}
```